Wen's approval bot for an online flower shop keeps receiving 400 errors. It sends an approval for every tool call that it sees. She would also like to know why some calls paused and others did not.

Each `agent.tool_use` and `agent.mcp_tool_use` event in Claude Managed Agents carries `evaluated_permission`, whose value is `allow`, `ask` or `deny`. Only `ask` events accept a `user.tool_confirmation`, and confirming anything else returns a 400. Wen's fix is to check that field and respond only when it is `ask`.

The events also help with her second question. They usually include an `evaluation` object naming the permission policy that produced the decision. Under the `auto` policy, where the server evaluates each call, the object also includes a `reason_code` such as `indeterminate` or `high_risk`.